The official Greenhouse MCP server connects Claude to a Greenhouse recruiting workspace and includes tools for applications and the hiring pipeline. Its Claude marketplace listing says that Claude can see every application by job and stage, move candidates forward, reject or unreject them with the right reason, convert prospects, and record hires.